Do not declare your existing organization free of protected health information (PHI) if your company holds a Business Associate Agreement with Anthropic and also has Legacy Zero Data Retention. Avoid making that confirmation through your account team, and avoid making it in the Verification Portal. With both arrangements in place, the path on Claude Platform on AWS is to use a new organization for the beta feature, Enterprise Frontier Safeguards.